**When non-interactive Claude Code waits for MCP servers**

A `-p` run of Claude Code that doesn't use `--input-format stream-json` already holds its first turn for MCP (Model Context Protocol) servers that haven't finished connecting. Passing `--mcp-config` explicitly lengthens the deadline for this wait, though cached servers are an exception. To make startup itself wait for the servers in a non-interactive session, assign `0` to the environment variable `MCP_CONNECTION_NONBLOCKING`. The wait before the first turn occurs with or without that assignment.